Two generated identifiers can appear when a Claude Messages API request calls a Skill you uploaded yourself. One, such as `skill_01AbCdEfGhIjKlMnOpQrStUv`, goes in `skill_id`. The other, such as `skver_01AbCdEfGhIjKlMnOpQrStUv`, is a version ID for the optional `version` field, where `latest` is also accepted. An entry like this in `container.skills` describes a custom Agent Skill, so its `type` must be `custom`. Here it is in Python, alongside the code execution tool that Skills depend on:

```python
container={
    "skills": [{
        "type": "custom",
        "skill_id": "skill_01AbCdEfGhIjKlMnOpQrStUv",
        "version": "latest",
    }]
},
tools=[{"type": "code_execution_20250825", "name": "code_execution"}],
```